**Q: Where does the code-modernization plugin's plan say how each phase gets tested?**

In section 6, Validation Strategy, of the Modernization Brief. The brief is the phased plan that the `/code-modernization:modernize-brief` command of Anthropic's code-modernization plugin for Claude Code writes to `analysis/$system/MODERNIZATION_BRIEF.md`, where `$system` is the name of the system being modernized. Section 6 works phase by phase. For each one, it states which combination of five validation methods applies: characterization tests, contract tests, dual-execution diff, property-based tests and manual UAT (user acceptance testing). Because the choice is made per phase, a reader can look up any phase and see which of the five methods will be used to validate it.